**Q: A colleague told me the FMP plugin for Claude only handles stocks. I mostly follow currencies and commodities, so I assume it's no use to me. Is that right?**

No, stocks are only one part of its coverage. FMP, a financial market data plugin in the Claude marketplace, also covers ETFs (exchange-traded funds), crypto, forex (foreign exchange), commodities, SEC filings and economic indicators. Its listing ends that list with "and more," so those categories aren't presented as the complete set. Both of your areas appear by name in the plugin's tool list, which includes `forex` and `commodity` alongside `crypto`, `etfAndMutualFunds`, `secFilings` and `economics`. The data it provides is real-time and historical.